**Q: People keep saying "security boundary" when they talk about deploying Agent SDK agents. What does that mean in practice?**

A security boundary is the line between components that you trust to different degrees. When you deploy Claude Code or an Agent SDK application, the environment the agent runs in sits on one side of that line. In a high-security deployment, you can keep sensitive resources, credentials being the typical example, on the other side, outside the boundary that holds the agent. The benefit shows up when something goes wrong inside the agent's environment: whatever you placed outside the boundary stays protected. This principle is meant for deployments that need hardening beyond Claude Code's defaults.